Correct the `.env` file, load it into the shell again, and retry the call one time. The launch-your-agent skill gives that sequence for a Claude Managed Agents request that fails because the `ANTHROPIC_API_KEY` value is missing from `.env` or contains a typo, and it names a billing issue as the third possibility. Reloading uses the skill's setup line:

```bash
set -a; source .env; set +a
```

In the skill's troubleshooting list, the status codes that point to these causes are 401 and 403.